A specific critique of a single experiment can lead to improvements in several, provided Claude is asked to recommend changes to the whole list. The probable reason is that Claude generalizes the feedback and carries it over to the other experiments. This observation appears in "Treat the first output as a draft", lesson 15 of the beta Claude Academy course AI Fluency for Scientists.